Prompt caching on the Claude API is sensitive to the Agent Skills list in a request's `container`. Skills render into the system prompt in a fixed order, so an identical list produces the same cacheable prefix and a cache hit. A changed list alters the prefix and misses. Keep the list and its order consistent across requests. Switching between these Python values breaks the cache:

```python
first = {"skills": [{"type": "anthropic", "skill_id": "xlsx", "version": "latest"}]}
second = {
    "skills": [
        {"type": "anthropic", "skill_id": "xlsx", "version": "latest"},
        {"type": "anthropic", "skill_id": "pptx", "version": "latest"},
    ]
}
```